# How to deploy settings to the Claude Science desktop app

These steps apply to the standalone Claude Science desktop app, which has closed. Access ended on December 16, 2026 (January 8, 2027 for Enterprise), and Claude Science is now in Claude.

1. **Use the per-member file.** The app has no native MDM (mobile device management) configuration channel on any operating system, because it reads neither a system-level managed-preferences file nor registry policy keys. The supported approach is to push config.toml to each member with your MDM or endpoint tool. The path is `~/.claude-science/config.toml` on macOS and Linux and `%USERPROFILE%\.claude-science\config.toml` on Windows.

2. **Decide what stays out of the file.** The sandbox network allowlist and the package mirror can instead be set once for every member under **Organization settings** > **Claude Science**.

3. **Write the top-level keys first.** `disable_telemetry` and `data_dir` belong above the first line in square brackets. Below such a line, Claude Science ignores them and shows no message.

```toml
data_dir = "/Users/ana/ScienceData"

[sandbox.network]
enabled = false
```

4. **Check the data folder.** `data_dir` keeps conversations, artifacts, and workspaces in a managed location, such as a new folder that your backup tooling covers. On macOS, keep that folder inside the member's home folder, as in the example. Work that is already on the computer remains in the old folder, and Claude Science stops showing it.

5. **Check the sandbox key.** The app runs analysis code in a local code-execution sandbox, and `enabled = false` under `[sandbox.network]` blocks network access from it. The `network_isolated` key under `[sandbox]` has a similar name and doesn't control this.